Noor's code posts a note to her consultancy's dashboard whenever a client call begins in Zoom. Starting a real meeting for each test is slow, so she wants to fake the notification.

The Zoom plugin's testing guide in Anthropic's knowledge-work-plugins repository tests a webhook handler locally by using curl to POST a mock `meeting.started` event to `/webhook`:

```bash
LOCAL_WEBHOOK_BASE_URL="http://YOUR_DEV_HOST:3000"

curl -X POST "$LOCAL_WEBHOOK_BASE_URL/webhook" \
  -H "Content-Type: application/json" \
  -H "x-zm-signature: v0=test" \
  -H "x-zm-request-timestamp: $(date +%s)" \
  -d '{
    "event": "meeting.started",
    "payload": {
      "account_id": "abc123",
      "object": {
        "id": "123456789",
        "uuid": "abcd-1234-efgh",
        "topic": "Test Meeting",
        "host_id": "xyz789"
      }
    }
  }'
```

Three headers go along: `Content-Type: application/json`, `x-zm-signature` and `x-zm-request-timestamp`. The JSON body has `event` and a `payload`, which holds `account_id` and an `object` with `id`, `uuid`, `topic` and `host_id`. The values are sample data, including the signature `v0=test`. Noor replaces `YOUR_DEV_HOST` with her own host.